Amazon Bedrock supports Claude's computer use tool (desktop control by screenshot, mouse, and keyboard) through the Messages API on twelve models. Ten have available status: Claude Fable 5.1, Claude Mythos 5.1, Claude Fable 5, Claude Mythos 5, Claude Opus 5.5, Claude Opus 5, Claude Opus 4.8, Claude Sonnet 5.5, Claude Sonnet 5, and Claude Haiku 5.5. The remaining two, Claude Opus 4.7 and Claude Haiku 4.5, are in beta. Amazon Bedrock (bedrock-runtime) is a separate platform entry with a different set of models.